**Is there a place in claude.ai that shows how our org's setup stacks up against what Anthropic recommends for security? I'd rather not compare settings one at a time.**

Yes. Open **Organization settings** in claude.ai and select **Security posture** in the sidebar. The page that loads has the heading **Security Center**, so the two names refer to the same place: one labels the sidebar item and the other sits at the top of the page.

That page compares your organization's Claude settings with Anthropic's recommended security controls. A control is a single recommended setting or practice, such as single sign-on, and each one is given a result. The page only reports on your settings, so it does not alter them.